About 16K compile errors hit Bun's port even though its file graph was clean; according to the Claude Code Migration Kit's README, they came from package-level cycles that had gone unchecked. The kit's dependency map looks for cycles both between files and between the target language's packages, and it also sets the order of work. A deterministic script produces it, not an agent's judgment: `scripts/depmap_*.py|.mjs`, used with `prompts/01` in Step 1.